**Results first or Claude's turn first? I keep second-guessing the order in my tool loop.**

Claude's turn goes first, then the results. In a hand-written tool loop with the Anthropic Java SDK's beta messages API, every pass appends exactly two messages to your `MessageCreateParams.Builder`:

```java
createParamsBuilder
    .addMessage(response)
    .addUserMessageOfContentBlockParams(toolResults);
```

`response` is the `BetaMessage` that asked for the tools. Add it unchanged, including any thinking blocks it contains. `toolResults` is a `List<BetaContentBlockParam>` that becomes a single user message, holding one `tool_result` block for each `tool_use` block in that response. Two tool calls therefore mean two results inside one message. Once both messages are on the builder, send the next request with `client.beta().messages().create(createParamsBuilder.build())`.